**How members' requests for a connector are grouped**

When several current members of a Claude Enterprise organization ask for the same directory connector, the Claude API represents their requests together as one object. No separate ID is assigned to it, so callers refer to it through `directory_connector.id`, the connector's directory listing ID. This object is the Connector Request, typed `BetaConnectorRequest`, and `POST /v1/organizations/connector_requests/{directory_connector_id}/deny` (Deny Connector Request) returns one. It belongs to the Connectors API, a beta that needs `anthropic-beta: ce-connectors-2026-09-16` and is closed to Claude Platform (Claude Console) organizations and those with HIPAA readiness enabled.